The v1 plugins of Claude for Healthcare were per-skill and per-server: `prior-auth-review`, `fhir-developer`, `clinical-trial-protocol`, `cms-coverage`, `icd10-codes`, `npi-registry` and `pubmed`. They remain installable, but only as deprecated aliases that resolve into the single `healthcare` plugin. The anthropics/healthcare README tells users to switch to `healthcare@healthcare` and warns that the aliases will be removed in a future release.